# Notes for approvers of a Claude Tag channel deletion

You may be the last person to approve a Terraform change that deletes an `anthropic_beta_claude_tag_slack_channel` resource block. That resource holds Claude's settings for one Slack channel in Claude Tag, through a beta API available only to Claude Enterprise organizations. The apply you approve removes the channel for good, so ask the author four things.

**Was the preparatory apply run?** An earlier `terraform apply` should have set `deletion_protection = false` and, in most cases, `enabled = false` in `settings`. An author may argue that the channel never turned Claude on. That doesn't settle it: when Claude is on through an inherited value, such as the workspace's, the Claude Tag API usually refuses the removal just as it would for a direct setting. A restricted compliance configuration is the exception, where removal succeeds with Claude on and `enabled` should be left alone.

**Was the order respected?** Checking the channel in claude.ai comes first and exporting transcripts second. Deleting the resource block and running `terraform apply` again come third and fourth.

**Are the right transcripts saved?** Transcripts refer to the channel by its agent ID, so ask for that ID and confirm that every transcript that must be kept was exported. The removal wipes the channel's sessions, memory, settings, and other Claude Tag data.

**Is deletion being used to fix stray edits?** If the complaint is that people keep changing settings by hand, removal is unnecessary. Terraform already reverses most outside changes at its next apply, and Claude Tag read-only mode prevents most manual edits from being made at all.